Ramp tries not to impose limits on how many tokens or dollars each individual spends, CTO Rahul Sengottuvelu said in Anthropic's "Office Hours with Boris Cherny" interview. The company wants people to be able to access any level of intelligence without limits. It relies on other measures instead: defaults, batch and flex APIs, and cheaper models for automations when they are not human controlled. Sengottuvelu added that Ramp always expects to stay on the latest frontier, so it does not want features or people to overfit on a certain model's behavior.